**A nightly job keeps calling for a former customer**

A fleet maintenance report writer disconnected a courier company last week, yet a scheduled task still fires for it each night and fails. The courier's old credentials also sit in the secret store, and nobody is sure whether they're worth keeping.

They aren't. After a Linked billing connection is unlinked (Linked billing belongs to Claude Platform OAuth, a beta service), its OAuth tokens no longer work, so deleting them from the store is fine.

The failures are expected as well. A request that tries to bill the unlinked courier receives `403 user_profile_billing_not_authorized`. If the task authenticates with the courier's own access token, the error can be `401 authentication_error` instead. The job's error handling should allow for either code, and billing the courier works again only after a new approval's code is exchanged.